# Worked Example: Watching a Support Thread on Google Cloud

An order-support team runs Managed Agents (beta) through Google Cloud, Anthropic managed, and a developer wants to watch one conversation thread live. The right call is Stream Session Thread Events, which delivers a single thread's events as server-sent events from `GET /v1/sessions/{session_id}/threads/{thread_id}/stream`.

**Building the URL.** On Google Cloud, that path follows a prefix holding the project, the `global` location and the workspace ID, which ends in `/invoke`. The access token is printed by `gcloud` and sent as a bearer token.

```bash
curl https://claude.googleapis.com/v1/projects/$ANTHROPIC_GOOGLE_CLOUD_PROJECT/locations/global/workspaces/$ANTHROPIC_GOOGLE_CLOUD_WORKSPACE_ID/invoke/v1/sessions/$SESSION_ID/threads/$THREAD_ID/stream \
    -H 'anthropic-version: 2026-10-21' \
    -H 'anthropic-beta: managed-agents-2026-04-01' \
    -H "Authorization: Bearer $(gcloud auth application-default print-access-token)"
```

Four variables must be set first: `ANTHROPIC_GOOGLE_CLOUD_PROJECT`, `ANTHROPIC_GOOGLE_CLOUD_WORKSPACE_ID`, `SESSION_ID` and `THREAD_ID`.

**Reading an event.** A customer's question in the thread is represented by an event like this one:

```json
{
  "id": "sevt_011CZkZGPp1iBcp4kaQSihUm",
  "content": [
    {
      "text": "Where is my order #1234?",
      "type": "text"
    }
  ],
  "type": "user.message",
  "processed_at": "2026-03-15T10:00:00Z"
}
```

There are two `type` fields to keep apart. The outer one, `user.message`, identifies the event. The inner one, `text`, identifies a block within the `content` array. To print the question, the developer reads the `text` field of the first block in `content`. For a log line, the `sevt_`-prefixed `id` and the `processed_at` timestamp identify the event and record when it was processed.